**Why an organization plugin's ask cannot be overridden**

When an organization's or built-in Claude Code plugin asks for permission on a tool call, a plugin the person installed can neither approve that ask nor change its wording. The engine, not the hook, records which plugin asked, in a field called `plugin`, and a classifier's allow does not clear an ask made by a hook. Since the evaluation that skips the user tier contains none of the person's plugins, a name appearing there identifies a built-in or organization plugin. The sec-default mod holds asks on that basis.